**Q: I saw something called Pyvar Arch Compute while browsing Claude plugins. What area does it cover?**

Pyvar Arch Compute is a plugin in the Claude marketplace, and it appears under two categories, Engineering and Code. Its listing gives the scope in a single line: "Arch: NumPy/Numba JIT, SciPy, Dask, Ray, Celery+Redis task dispatch". The word "Arch" stands for architecture, so the plugin's subject is how a system is put together, and the listing names the tools involved. Those are NumPy with Numba JIT (just-in-time compilation), SciPy, Dask, Ray, and Celery paired with Redis for task dispatch.